Data sharing is a setting for Claude Opus 5.6 on Claude Models on Google Cloud (Google managed). Once it is on, Anthropic has access to the prompts you send to that model and to the responses it returns. If you need zero data retention, do not enable it. Leave the setting off and get in touch with your account team at either Google Cloud or Anthropic.